# How to publish a changed skill to Claude for M365 users

These steps apply when the Claude Office add-ins are deployed through Bedrock, Vertex AI, Foundry or an LLM gateway, and a bootstrap endpoint delivers admin-provisioned skills in its `skills` array.

1. **Upload the new file** to the host that the entry's `url` points to.
2. **Compute its SHA-256** and put it in the entry's `sha256` as 64 hexadecimal characters. A download that doesn't match is refused. With a `sha256`, a pane (an open instance of the add-in) that holds a copy fetches the file again only when the value changes. Without one, it downloads the file every time it loads the array, including whenever a user opens a list of skills.
3. **Never skip the hash update.** If the file changes or disappears while `sha256` stays the same, panes that hold the skill keep the old copy and send no warning log record until the pane loads again. Moving the file isn't a signal either: for an entry with `sha256`, only a different `sha256`, `name` or `description` counts as a change, and a new `url` alone does not. Adding, removing or reordering entries does count, as does an entry that failed last time.
4. **Trigger a check.** The array loads when the pane loads and at each scheduled bootstrap call before the response expires. An extra call follows New chat, the first message of a chat (typed or picked from a suggested prompt), or opening a list of skills with `/` at the start of a word or with + and then Skills.
5. **Test after the load ends.** Chats never wait for this background load, so a message sent too early goes without the new skill. All skills of a load appear together after its last download, and an open list then shows them. If the call fails or exceeds 10 seconds, the existing skills stay.